# Decision guide: convert a Claude Code hook to a prompt, or keep the script?

A Claude Code plugin hook can be a command hook, which runs a script, or a prompt-based hook, whose natural-language criteria are evaluated by an LLM. The hook migration guide in the plugin-dev toolkit (hook-development skill, anthropics/claude-plugins-official) concludes that migrating to prompt-based hooks makes plugins more maintainable, flexible and powerful, and it also keeps a role for scripts.

**Is the check deterministic?** Keep the command hook. The guide reserves command hooks for deterministic checks, such as comparing a file's size against a limit.

**Does the hook integrate an external tool?** Keep the command hook here too. External tool integration is the other reserved use.

**Does the script search for a substring that stands for a wider risk?** Convert it using the "String Contains → Natural Language" pattern. This check:

```bash
if [[ "$command" == *"sudo"* ]]; then
  echo "Privilege escalation" >&2
  exit 2
fi
```

becomes the prompt "Check for privilege escalation (sudo, su, etc)".

**Does the script join several tests with `||`?** Apply the "Multiple Conditions → Criteria List" pattern. A line such as `if [ condition1 ] || [ condition2 ] || [ condition3 ]; then` turns into a numbered prompt: "Check: 1) condition1 2) condition2 3) condition3. Deny if any fail."

**Has the hook been converted?** Set its timeout. According to the guide, an appropriate value for prompt hooks is usually 15-30 seconds. The setting goes in the hook's `timeout` field:

```json
{
  "type": "prompt",
  "prompt": "Check for privilege escalation (sudo, su, etc)",
  "timeout": 15
}
```